Suppose a nightly export pulls Claude Code metrics for a large engineering organization and needs too many round trips at the default size of 20 records per page. The Claude Code Analytics API, part of the Admin API, can return as many as 1000 records in one page, which is its maximum. The export raises the page size by sending an integer in the optional `limit` query parameter.

```bash
curl "https://api.anthropic.com/v1/organizations/usage_report/claude_code?\
starting_at=2025-09-08&\
limit=1000" \
  -H "anthropic-version: 2026-10-21" \
  -H "x-api-key: $ANTHROPIC_ADMIN_KEY"
```